**Why an unchanged name can be listed in a Claude Code profile update**

Suppose a request updates a Claude Code managed-settings profile with a new settings document and also resends the profile's current name. The resulting compliance activity lists both `"name"` and `"settings"`, even though the name stayed the same, because it reports the fields the request wrote without comparing old and new values. That list is the optional `updated_fields` array on the `org_claude_code_managed_settings_profile_updated` activity type, read through `GET /v1/compliance/activities` in the Claude API.